"Where does this actually run?" asked a developer of a farm-yield tracker, who had attached Anthropic's ready-made spreadsheet package to a request and left the tool list empty.

That package is the `xlsx` Agent Skill, and Agent Skills connect to the Messages API through the code execution tool. They run inside the code execution environment, so a request that uses a Skill must carry that tool in its `tools` array. The model must also be one listed in the code execution tool's API support section. The corrected request in the Python SDK:

```python
client = anthropic.Anthropic()

response = client.messages.create(
    model="claude-opus-5-6",
    max_tokens=4096,
    container={
        "skills": [{"type": "anthropic", "skill_id": "xlsx", "version": "latest"}]
    },
    messages=[{"role": "user", "content": "Create an Excel file of wheat yield by field"}],
    tools=[{"type": "code_execution_20250825", "name": "code_execution"}],
)
```

The same requirement holds for custom Skills that a developer uploads.